Code review at a car rental company turned up a half-finished freshness check. The Python service that approves staff prompts to Claude refused old requests, but it accepted any date in the future and crashed on a non-numeric value.

With Inference hooks, available only to Claude Enterprise organizations, Anthropic stamps each signed call to this AI security server with `webhook-timestamp`. The header is the signing time in Unix seconds, written as a decimal string. To stop captured requests from being replayed, the server refuses a timestamp that is over 5 minutes away from its own clock, whether earlier or later:

```python
try:
    signed_at = int(timestamp)
except ValueError:
    return False
if abs(time.time() - signed_at) > 300:
    return False
```

The `abs` makes the window two-sided. A rejection here means either a replay or clocks that disagree.